Two prompts for a Claude bus-timetable assistant have each been run three times per question, on a machine without `node` or `bun`. A few runs failed with API errors. The developer must decide which columns to show and whether the failures count.

The claude-api skill defines a fallback markdown table for this situation, computed from `results.jsonl`. It lists the case, the split, and each variant's mean of the primary metric. A variant is a tested version, such as `baseline` or `v2`.

The mean covers only status-ok reps, where a rep is one repeated run of a case. If one of three reps errored, the cell averages the other two. These are the same numbers that `trajectory/scores.tsv` would hold had a report builder run. The trace file paths are delivered along with the table.